Real photos, a description, the cancellation policy and traveler ratings make up the full details that a traveler can review for a tour or activity. A user reaches this information by tapping into the activity of interest. The detail view is part of Civitatis, the tours and activities plugin listed in the Claude marketplace.